# Worked example: an expired certificate leaves sessions queued

A team runs Claude Code sessions on a small fixed fleet of three runners, all configured with the address of a self-hosted Agent Proxy. One morning no session starts.

**What the runners report.** Each failure message contains `reach the self-hosted agent proxy at`, the proxy's host and port, and a certificate failure as the reason. The message comes from a test that precedes every session: the runner tries for 5 seconds to connect to the proxy and complete a TLS handshake, and it fails the session when it can't.

**Narrowing it down.** A certificate or TLS handshake failure has a short list of checks, and the operator takes them in turn:

1. Is the port in the address the proxy's TLS port? It is.
2. Does the certificate name the host in the proxy's address? This team has no TLS terminator, so the certificate to inspect is the listener certificate, `tls.crt`. It names the right host. With a terminator, the terminator's certificate would need the check.
3. Does the runner trust both certificate authorities (CAs)? It does.
4. Is the certificate unexpired? It expired overnight.

**After the fix.** The operator corrects the certificate, yet the sessions remain queued. On a small fixed fleet, this can happen once every runner has failed them. The operator replaces one runner to clear the condition.

The order is part of the remedy. The proxy has to be back, or its certificates fixed, before a runner is replaced. A replacement started earlier would face the same 5-second handshake test against the same expired `tls.crt`.